The block on other accounts, labeled **Block other accounts after a member signs in** in the Enterprise Admin Console, can lock your organization out when a different Claude Enterprise organization turns it on and yours doesn't. After a user uses Claude Desktop signed in to that other organization, they can't switch to yours on the same computer login. Devices that already run your configuration keep it until their user signs out or switches away.